Claude Sonnet 5 runs the permission checker in Claude Tag (Claude in Slack), which reviews each action Claude is about to take in channel sessions and routines. On the Enterprise plan, keep it turned on under **Model access** on the **Models** page (`claude.ai/admin-settings/models`), even when no scope's **Model** setting names it. While Claude Sonnet 5 is off, the checker blocks actions it would otherwise allow, such as API calls, unless an auto mode allow rule (a pre-approval for an action) names them.